**Least-privilege habit: I scoped `ListWorkspaces` and `CreateWorkspace` to a workspace ARN on Claude Platform on AWS. Neither works. What's wrong?**

Both are account-scoped operations, so putting a workspace ARN on them has no effect. Grant `aws-external-anthropic:CreateWorkspace` and `aws-external-anthropic:ListWorkspaces` with `Resource: "*"` instead:

```json
{
  "Effect": "Allow",
  "Action": [
    "aws-external-anthropic:CreateWorkspace",
    "aws-external-anthropic:ListWorkspaces"
  ],
  "Resource": "*"
}
```

You can keep actions such as `CreateInference` limited to a workspace ARN and add this as a separate statement in the same IAM policy. Wildcards follow the same rule: a statement allowing `aws-external-anthropic:*` on one workspace ARN nominally includes these two actions, yet the ARN constraint silently filters them out.